**Platform availability of the server-side `fallbacks` parameter**

`fallbacks`, the beta Claude API parameter that re-runs a refused request on a fallback model server-side, is not offered everywhere Claude is served. It is unavailable on Amazon Bedrock, Vertex AI and Microsoft Foundry. For Claude Platform on AWS, Anthropic's docs do not list it. On all four platforms the substitute runs on the client: register `BetaRefusalFallbackMiddleware` on the SDK client, such as the one from the Anthropic Python SDK.